**What's the minimum needed to define a subagent in Python?**

Q: First time trying subagents with the Python Agent SDK. How do I declare one in code, and what do I have to fill in?

A: Create an `AgentDefinition`, the dataclass in `claude-agent-sdk` that configures a subagent programmatically. Just two fields are required. `description` explains in natural language when the agent should be used, and `prompt` is the agent's system prompt. All remaining fields are optional and default to `None`.

Put the definition in the `agents` dict of `ClaudeAgentOptions`, with the agent's name as the key:

```python
from claude_agent_sdk import AgentDefinition, ClaudeAgentOptions

options = ClaudeAgentOptions(
    agents={
        "code-reviewer": AgentDefinition(
            description="Reviews code changes",
            prompt="You are a code reviewer. Report issues in the diff.",
        ),
    },
)
```